# Building the smallest MCP tunnel proxy configuration, then growing it

A useful way to learn the proxy for MCP tunnels on Claude Platform (research preview) is to start with only the fields that lack defaults. Those are `listen_addr`, `tls.cert_file`, `tls.key_file` and `routes`. The values below are placeholders.

```yaml
listen_addr: 0.0.0.0:8443
tls:
  cert_file: /certs/server.crt
  key_file: /certs/server.key
routes:
  docs.tunnel.example.com: http://10.1.2.3:8000
```

Compose deployments keep this at `/etc/mcp-gateway/config.yaml`. Helm deployments render it into a ConfigMap from `gateway.config.*` values.

Notice the shape of `routes`. It is a flat `map[string]string` and never a list. Each value names an upstream MCP server in the exact form `scheme://host:port`, and the port cannot be dropped. The key above is a full hostname, since `tunnel_domain` is not set.

**First addition: an encrypted upstream.** Changing the upstream scheme to `https://` creates a new obligation. The proxy needs a trust anchor for the upstream certificate and has none by default, because `upstream.tls.ca_file` is unset and `upstream.tls.include_system_cas` is `false`. At least one must be set:

```yaml
upstream:
  tls:
    include_system_cas: true
```

**Second addition: operational tuning.** Two optional fields control logging and shutdown. `log_level` defaults to `info` and also accepts `debug`, `warn` and `error`. `shutdown_timeout` is the time given to in-flight requests during graceful shutdown, and its default is `30s`.

```yaml
log_level: warn
shutdown_timeout: 60s
```